Grafana Assistant, the Claude-powered multi-agent assistant from Grafana Labs, carries out investigations when prompted about service issues. It navigates through logs and metrics, identifies errors, analyzes latency patterns and provides root cause analysis with recommended actions. For complex observability tasks, the assistant breaks the work into logical steps and shows its reasoning and tool usage throughout.